Giving a session access to a memory store raises a header question in Claude Managed Agents (beta), since Memory Stores have their own value, `agent-memory-2026-07-22`. That value is for memory store calls, and attaching a store to a session is not one of them. The attachment is a session call, so the header it still uses is `managed-agents-2026-04-01`, the same one that enables Agents, Environments and Sessions.